Before an outside OIDC identity provider can take part in Workload Identity Federation (WIF) on Claude Platform, the organization has to put that provider on record. The record holds a label, the provider's URL, and instructions for retrieving its signing keys, which the Admin API accepts as `name`, `issuer_url`, and `jwks`. An `org:admin` OAuth token authorizes the call; an Admin API key does not. What comes out of this registration is a federation issuer, recognizable by an ID beginning with `fdis_`.